**What `"blocked"` does to a Microsoft 365 connector tool**

`"blocked"` is a value an administrator assigns to a tool in the `toolPolicy` of the `m365` entry in `managedMcpServers`, which configures the remote Microsoft 365 connector for Claude Desktop on 3P:

```json
"toolPolicy": {
  "sharepoint_upload_file": "blocked"
}
```

The value has two visible effects. Claude Desktop removes the tool from Claude's session, and the connector settings show the tool as blocked by your organization. It doesn't alter the scopes approved in Microsoft Entra. Revoking a write scope in Entra behaves differently: the tool still appears in Claude Desktop, and calls to it fail.